**Q: Some turns in my Python agent are plain text and some call tools. How should a loop that caches tool output handle both?**

Start each iteration with `tool_response = None` and fill it only on tool turns. The beta tool runner in Claude's Python SDK yields each assistant message, and `stop_reason == "tool_use"` marks those that called a tool. The response you get is a dict holding `"role": "user"` and a `"content"` list. Set `cache_control` on each `tool_result` block to enable prompt caching, then append the message and the edited response together so the runner doesn't add the original.

```python
for message in runner:
    tool_response = None
    if message.stop_reason == "tool_use":
        tool_response = runner.generate_tool_call_response()

    if tool_response is not None:
        for block in tool_response["content"]:
            if block["type"] == "tool_result":
                block["cache_control"] = {"type": "ephemeral"}
        runner.append_messages(message, tool_response)
```